**Reference note: what a session tools update changes in Claude Managed Agents (beta, Python)**

A session that already exists is tightened by updating the tools of that session itself. Two rules apply:

- **State:** the session must be `idle`.
- **Semantics:** the array you send replaces the session's whole `tools` array.

Suppose a support session was started with too many built-in tools. This toolset entry reduces it to three:

```python
toolset = {
    "type": "agent_toolset_20260401",
    "default_config": {
        "enabled": False,
        "permission_policy": {"type": "always_ask"},
    },
    "configs": [
        {"name": "read", "enabled": True,
         "permission_policy": {"type": "always_allow"}},
        {"name": "write", "enabled": True,
         "permission_policy": {"type": "auto"}},
        {"name": "web_fetch", "enabled": True,
         "allowed_domains": ["help.example.com"],
         "permission_policy": {"type": "auto"}},
    ],
}
```

Everything unnamed is off, and a tool enabled later without its own policy falls back to `always_ask`, which waits for approval. The `auto` policy, under which the server evaluates each call, is enough for `write` and `web_fetch`, because the most a customer's ticket can cause with them is a changed sandbox file or an opened help center page. Any custom tool or MCP toolset the session should keep has to be sent in the same array.

In a multiagent session, where several agents work together, the effect divides as follows:

| Setting | Other agents in the session |
| --- | --- |
| New `allowed_domains` and `blocked_domains` on the web tools of the agent the session runs | Applied, from each agent's next turn |
| Enabled tools | Unchanged |
| Permission policies | Unchanged |

The two unchanged rows can be altered only by updating each agent and then starting a new session. Java and PHP spell the lists `allowedDomains` and `blockedDomains`, while C# and Go use `AllowedDomains` and `BlockedDomains`.